How many samples should a prompt to the Claude API contain, and how can their quality be checked? Three to five give the best results on current Claude models (Claude 4.6 and later, plus Claude Haiku 4.5). As for quality, one option is to hand the drafts to Claude and request a review of how relevant and how diverse they are. Another is to have Claude produce further samples modeled on the starting set. The technique these samples serve is few-shot prompting.